When something times out on Claude Platform on AWS, the elapsed hours hint at which limit was reached. An agent that needs reauthentication after 6 hours with no user events has hit the autonomous-run limit for Managed Agents sessions. A minted credential that expires at 12 hours has hit the ceiling for short-term API keys. That key may also end sooner, since its lifetime is the smallest of three values: the duration requested, the expiry of the credential behind it, and 12 hours.